Technicians using a solar-installation app want a small "waiting" badge on any instruction that the agent hasn't reached yet. The developer has been guessing with a five-second timer.

In Claude Managed Agents (beta), the session's history already answers the question. Each event there carries a `processed_at` timestamp, set when that event finishes processing. Java and PHP call it `processedAt`; C# and Go call it `ProcessedAt`. On an event the app sent, the field is empty for as long as the event is queued behind earlier ones. Empty means `null`, or `None` in Python and Rust, `nil` in Ruby, `Optional.empty()` in Java, and `time.Time{}` in Go.

Three event types never need the badge. `user.define_outcome`, `user.custom_tool_result`, and `user.tool_result` are processed on receipt, so they are echoed back with `processed_at` already filled in.